**Q: I'm reading through the Python files in the Sentry triage quickstart for Claude Managed Agents. My guess is that `oauth_setup.py` handles the Sentry login and `managed_agents.py` is shared plumbing for the other scripts. Have I got that right?**

Yes, that is how they divide. `oauth_setup.py` runs the browser OAuth authorization with PKCE, then creates the `mcp_oauth` credential and validates it. That credential is the vault entry Anthropic attaches to the agent's connection to Sentry's hosted MCP server.

`managed_agents.py` holds the common pieces: the shared client, the loading of env values and `sentry-config.json` (the file with the two non-secret Sentry slugs), the lookup in `claude-lock.json` (where `ant apply` records resource IDs), and event streaming. Both files live in `managed-agents/sentry` in the anthropics/claude-quickstarts repository.